A developer on a language-exchange app saves the office gateway as `203.0.113.5`, reads the list back, and finds `203.0.113.5/32`. Their equality test fails on every run.

The Claude Admin API's IP allowlist endpoints (beta, header `admin-ip-allowlist-2026-10-22`) normalize each range before storing it:

| Sent | Stored |
| --- | --- |
| `203.0.113.5` | `203.0.113.5/32` |
| `203.0.113.5/24` | `203.0.113.0/24` |
| `2001:DB8:0:0::/48` | `2001:db8::/48` |

The local copy should use the stored forms. Two spellings of one network in the same write return 400 `ip_allowlist_duplicate_range`, with the network in `ip_range`; one entry must go.

For a simpler check, the response's `ip_ranges_version` depends only on the ranges. Identical lists share a version whether the allowlist is on or off, so an unchanged version means unchanged ranges, and it says nothing about enforcement.